**Asking for a TRES Finance recalculation while one is running**

A cost basis calculation may already be under way when a user asks for another one in TRES Finance, and the status `IN_PROGRESS` shows this. For that case, the TRES Finance plugin for Claude Code has Claude read the status first and report to the user that the run has not finished. The rule sits in the tres-cost-basis skill as the guardrail named "Status check before trigger".